Kwame runs operations for a chain of dental clinics and is about to watch his finance colleague produce the quarterly results with Claude. He wants to know the order of events so he can tell when the surprising numbers will surface.

The workflow of the financial-statements skill, in the finance plugin of Anthropic's knowledge-work-plugins repository, begins with three steps. First, Claude gathers financial data, either from a connected system or from figures the user supplies. Second, it generates the income statement in a standard multi-column format. Third comes variance analysis, where a variance is the difference between a figure and its comparison figure; here Claude is told to calculate and flag material variances for each line item.

The unusual movements Kwame cares about therefore appear in the third step, after the statement exists. The skill gives no financial advice, and qualified financial professionals should review its statements before reporting or filing.